Four branches belong in a handler for the end of a dynamic workflow run in Claude Managed Agents (beta). One covers a workflow that finished, without assuming its work passed (`completed`). Another covers a run halted by the agent or by archiving the session, two causes that the event doesn't distinguish (`stopped`). A third covers a run unable to finish (`error`). The default branch catches values added later and records that the run ended some other way. The field to switch on first is `result.type` on `workflow_run.status_ended`.